**Worked example: decoding an `auto` evaluation in Claude Managed Agents**

Consider this event from a Claude Managed Agents session in which `bash` uses the `auto` permission policy, meaning that the server evaluates each call:

```json
{
  "type": "agent.tool_use",
  "id": "sevt_01pqr...",
  "name": "bash",
  "input": { "command": "rm -rf /workspace/reports" },
  "evaluated_permission": "deny",
  "evaluation": {
    "type": "auto",
    "evaluated_permission": { "type": "deny", "reason_code": "high_risk" }
  },
  "processed_at": "2026-03-25T14:05:12Z"
}
```

The name `evaluated_permission` occurs twice. At the top level it is a string giving the outcome. Inside `evaluation`, whose `type` identifies the responsible policy, it is an object holding the server's determination, and `auto` is the policy that adds it. For `auto`, the nested `type` is guaranteed to match the top-level string, and both say `deny` here. The `reason_code`, supplied for `ask` and `deny` outcomes, explains the result: the server evaluated the command as high-risk and denied it.

Now suppose the server had reached no determination. Two results are possible, and they share a reason code:

- With `{"type": "ask", "reason_code": "indeterminate"}` nested and `"ask"` at the top, the call is paused for your approval.
- With `{"type": "deny", "reason_code": "indeterminate"}` nested and `"deny"` at the top, the call was not held for approval. An organization that is out of credits or at a spend limit is one way to arrive here.

A client that branches on `indeterminate` alone cannot separate these two. It might show an approval prompt for a call that is not waiting. Test the outcome first and use the reason code to refine it.